# What the Claude Code GitHub Action is, and what it is not

Claude Code GitHub Actions is a GitHub Action, named `claude-code-action` and published at github.com/anthropics/claude-code-action, that runs Claude Code inside a repository's workflows. Its configuration lives in workflow files kept in that repository. Typical jobs for it are turning an issue into a pull request, fixing a bug from a comment, and automating a task that recurs.

Work reaches the action by two routes. The first is a mention: someone writes `@claude` in a comment on a pull request or an issue, and Claude analyzes the code, implements changes, and pushes commits. The second needs no comment from anyone. You give the action a prompt, and it runs that prompt automatically on a GitHub event, which can be any GitHub event.

Because the Claude Code name covers several products, the action is easy to confuse with its neighbors:

- **Code Review** reviews every pull request automatically, and you write no workflow to get it.
- **Claude Code in the cloud** means Claude Code sessions that run on cloud infrastructure rather than on your own machine.
- **GitHub Enterprise Server** is the integration for using Claude Code with self-hosted GitHub.
- **Claude Agent SDK** is for custom automation that runs outside GitHub Actions.

The last of these has a closer tie to the action than the others do, because the Claude Code GitHub Action is itself built on the Claude Agent SDK. A team whose automation is driven by GitHub events uses the action and its workflow files, while a team whose automation runs somewhere other than GitHub Actions builds on the SDK.